**Design note: a scheduled research agent on self-hosted Claude Managed Agents**

*Goal.* An agent with the `web_search` and `web_fetch` tools reads web pages in sessions that a scheduled deployment starts. This note lists the server behaviors that the design has to allow for.

*Authorization.* Confirm first that the server doesn't use our own authorization service, because such a server runs no schedules. The scheduled deployment's runs would show no error in that case. Busy or downed servers are the other error-free cause of missing sessions, since they lead to late and skipped runs.

*Web tool settings.* The agent and the server's `web_tools` settings have to match. A mismatch gives a `400` both when the agent is saved and when a session starts with it, and the message's ending identifies the reason. For an ending like `web_search is turned off`, we either turn web tools on or mark that tool's entry in the agent with `"enabled": false`. For a message naming a disallowed domain or a maximum content size, we adjust the agent to the server's limits on what agents can read.

*Supplying URLs.* `web_fetch` accepts URLs only from certain sources. On `url_not_in_prior_context`, the client sends the URL in a user message. If that still fails and the page redirects to another site, the client sends the final URL.

*Dependencies.* An archived or missing environment or vault makes the server pause the scheduled deployment, and so does a blocked MCP server host. Its creator has to repair the problem and unpause it, so we record who that is.